End-customer ZDR applications are a Claude Platform process in which a vendor's customers, called end customers, ask Anthropic directly for zero data retention (ZDR) on Covered Models. The process is meant for vendors that Anthropic has told their customers apply this way. The vendor sends each end customer an enrollment link, the customer applies from that link in the Verification Portal at portal.anthropic.com, and Anthropic reviews the application. A review can take several weeks.